**Recognizing a transparency log key response and where it came from**

JSON of the following shape lists the keys that verify signed checkpoints of the beta Access Transparency transparency log:

```json
{
  "type": "transparency_log_keys",
  "origin": "axt.anthropic.com/25f6429a-3293-49bf-afed-cb312911554b",
  "log_keys": [
    {
      "verifier_key": "axt.anthropic.com/25f6429a-3293-49bf-afed-cb312911554b+<key_hash>+<base64 key>",
      "key_hash": "<8 lowercase hex digits>",
      "fingerprint": "<64 lowercase hex digits>",
      "algorithm": "ecdsa_p256_sha256",
      "public_key": "<base64 DER SubjectPublicKeyInfo>"
    }
  ]
}
```

To obtain it, send a Compliance Access Key in `x-api-key` and `anthropic-version: 2026-10-21` to the Compliance API's keys endpoint:

```bash
curl --fail-with-body -sS \
  "https://api.anthropic.com/v1/compliance/transparency_log/keys" \
  -H "x-api-key: $ANTHROPIC_COMPLIANCE_ACCESS_KEY" \
  -H "anthropic-version: 2026-10-21"
```